**`default_config` versus `configs` in a Claude Managed Agents toolset: what's the difference?**

Both are fields of the `agent_toolset_20260401` entry, which is an element of the `tools` array passed to `client.beta.agents.create`. `default_config` is a single object of defaults for the toolset. `configs` is an array in which each entry picks one tool by `name` and sets `enabled` for it.

```typescript
tools: [
  {
    type: "agent_toolset_20260401",
    default_config: { enabled: true, permission_policy: { type: "auto" } },
    configs: [
      { name: "web_fetch", enabled: false },
      { name: "web_search", enabled: false },
    ],
  },
],
```

This TypeScript example enables the toolset by default with the `auto` permission policy, then turns off the two web tools by name. Under `auto`, a tool call can pause for approval. Answer `deny` in unattended runs, and never answer `allow` to every paused call.